**How to run a browser task with the tool runner in the Anthropic Python SDK**

These steps use the beta tool runner with `browser_toolset_20260801`, the toolset whose member tools (`navigate`, `screenshot`, `left_click` and others) let a model operate a browser.

1. Write or adapt a driver. The SDK supplies only an abstract class to subclass, with no browser driver and no URL policy. A Chrome DevTools Protocol example lives in anthropics/claude-quickstarts.
2. Open the driver as a context manager and put the instance in `tools`. Below, `MyBrowser`, `example_policy` and `backend` are your own code.

```py
from anthropic import Anthropic
from my_browser import MyBrowser, example_policy

with MyBrowser(backend, url_policy=example_policy(["example.com", "iana.org"])) as browser:
    runner = Anthropic().beta.messages.tool_runner(
        model="claude-sonnet-5-6",
        max_tokens=1024,
        tools=[browser],
        messages=[{"role": "user", "content": "Open example.com and tell me the page heading."}],
    )
    for message in runner:
        print(message)
```

3. Expect each call to be screened before your driver sees it: `url_policy` for `navigate`, `file_policy` for `file_upload`, and then `confirm` for all members.
4. Plan for partial turns. The runner performs a turn's browser actions one after another, and the first action that fails or is refused ends the browser work for that turn. Tools outside the toolset still run in that turn.
5. Close the browser yourself. The runner never closes it, which is why a single driver instance can serve several runs.

Order matters inside the driver's `close()`. The base class's `close()` waits for calls that are still in flight, so it goes first and the backend shuts down afterwards:

```py
def close(self) -> None:
    super().close()
    self.backend.close()
```